Two-factor authentication is required of Members in the Model Context Protocol (MCP) project, and security onboarding is required of Maintainers. Alongside those role-specific rules, privilege is granted in graduated steps governed by timeline requirements, and multi-organization sponsorship guards against organizational capture. Together these four measures make up the security approach of SEP-2148, the MCP Contributor Ladder, which was created on 2026-01-15.